Existing users of a Zoom Team Chat API app might have to authorize it again after the developer changes its scopes. Reauthorization is described as something that may be required, so a developer editing scopes should allow for it among people who connected earlier. The warning is one of the pitfalls recorded in the Team Chat token management example of the partner-built Zoom plugin for Claude, hosted in the GitHub repository anthropics/knowledge-work-plugins.